Some calls in a genealogy research assistant were meant to identify themselves by authentication token only, so a developer once added a line that stripped `X-Api-Key` from them. During the move to Claude API version `2026-10-21`, a teammate proposes renaming the stripped header to `Authorization`.

The right change is to delete the line. In the Python, TypeScript, Go, PHP, and Ruby SDKs for this version, an API key and an authentication token share the `Authorization` header, so removing that header would remove the token itself.

With the line gone, one check remains. A client holds a single credential, and for these calls it must be the token. If the code passes no credential and both `ANTHROPIC_API_KEY` and `ANTHROPIC_AUTH_TOKEN` are set, the client picks the key. In Python, for example, passing `auth_token` explicitly makes the token the only credential used.